Three to five approval prompts is a healthy number for one skill, while nine makes it worse than doing the task manually. Each prompt should spell out the action first, for example how many emails go out, the total amount involved and the sending address. A bare "Ready to proceed?" is a rubber stamp, not consent, and the first time it goes wrong the owner stops trusting every gate in the plugin. This guidance on approval gates is from `skill_authoring.md` in Anthropic's Small Business plugin.